Devon owns a small architecture studio on a Claude Team plan. A friend at a larger company mentioned a switch that keeps Claude's processing inside the United States, and Devon has clicked through every settings page without finding it.

Nothing is broken. The switch is US-only inference, which keeps an organization's inference (the model processing behind each Claude response) on US servers. It is available only on usage-based Claude Enterprise plans. An organization on a Team plan does not see the setting at all, and neither does an organization on a legacy seat-based Enterprise plan. Devon's friend sees it because their company is on a usage-based Enterprise plan, and having such a plan is the condition for the setting to appear.